The developer of a prompt filter for a game studio wants Claude requests that mention unreleased titles blocked. His handler returns HTTP 403 for those prompts, and to his surprise some of them go through anyway.

With Inference hooks (Claude Enterprise only), Anthropic asks the organization's AI security server for a verdict, and a 403 is not one. It is a webhook failure, the category that covers timeouts, non-200 statuses including redirects, unparseable or oversized response bodies, and unreachable endpoints. A webhook failure never turns into a deny. The organization's failure handling setting decides the outcome instead: the affected request or file is either blocked or proceeds without inspection.

To block deliberately, the handler should respond with HTTP 200 and a deny body:

```json
{
  "action": "deny",
  "deny_reason": "Remove the name of the unreleased title and try again."
}
```